**Q: There seem to be three ways to ship managed settings to Claude Code. Which one should we pick?**

Two questions decide it: what kind of organization you have, and how much of your fleet is under MDM.

Choose server-managed settings, which you set as JSON in claude.ai's **Organization settings > Claude Code > Managed settings**, if you have a Claude for Teams or Enterprise organization on claude.ai and your devices aren't all under MDM. Both conditions apply.

In any other case, use an MDM policy or the managed settings file, `managed-settings.json`, placed at the platform's system path. A company whose devices are all enrolled in MDM falls into this second group, as does one without a Teams or Enterprise organization on claude.ai.